One desktop, reached over VNC through the RFB protocol and without any VNC library, is all that a small driver in Claude Quickstarts handles. Two scripts accompany it: the first runs the driver with the tool runner, the second exercises it with no model. Available in both Python and TypeScript, the example exists to show the interface of `computer_toolset_20260801`, Claude's computer toolset, and is not production code. Its name in the anthropics/claude-quickstarts GitHub repository is Computer Toolset Quickstart.